**Design note: permissions for shell commands embedded in Claude Code skills**

Skills in Claude Code can contain `` !`<command>` `` placeholders whose output is inserted before Claude reads the skill. These injected commands run during rendering, and the user is never asked for permission at that stage. Claude Code evaluates each command against the permission rules up front, and the outcome depends on the result and the mode.

| Situation | Outcome |
| :- | :- |
| A deny rule matches | Abort with `Shell command permission check failed for pattern "..."` |
| Result isn't allow, outside auto mode | Abort |
| Approval would be needed, in auto mode | Skill loads; Claude is told to run the command first |

For sessions outside auto mode, a skill author should list commands that no rule matches in the `allowed-tools` frontmatter field. Doing so can't override a deny or ask rule, and the field is ignored when only managed permission rules apply. In that case `/status` shows the skill under `allowed-tools ignored this session`.

Auto mode defers the command instead. Claude makes the call itself, and that call passes through auto mode's usual checks. Two cases still abort: a forked skill (one with `context: fork`) that sets `agent`, and a session in which Claude lacks the shell tool that runs injected commands.

Teams that audit shell activity need the right hook. Injected commands that run while a skill loads don't trigger `PreToolUse` hooks. A `PreSkillShellCommand` hook is the way to log or block those that have passed the permission check.